A computer science student, Farid, is writing a report on what lets a coding agent do real work in a project. He wants a concrete product to illustrate the parts. Anthropic's case study on JetBrains offers one. JetBrains built Claude Agent on the Claude Agent SDK, Anthropic's software development kit for agents, and so it uses the same foundational building blocks that make Claude Code effective. The case study names four: context management, file operations, tool calls and code execution. Claude Code is Anthropic's standalone coding agent, and with Claude Agent these four capabilities are now native within JetBrains IDEs. Farid can list all four and explain that JetBrains obtained them by building atop the SDK.